The Zoom plugin's Contact Center reference addresses the case where the same bearer token can call Zoom Phone endpoints but Zoom Contact Center endpoints return 401 or invalid token. It advises confirming that Contact Center scopes are on the active token, not only in the app config. It also advises confirming that the requester has Contact Center admin permissions in the target account.